One ticket at a fishing-forecast startup says that attaching the company's key to a Claude workspace gets refused with a message about data retention. A second ticket says that another workspace offers no place to choose a key at all. The engineer on duty treats them as unrelated bugs.

Both have the same root on Claude Platform: a customer-managed encryption key (CMEK) needs a workspace that retains data. The refusal appears when the organization uses legacy zero data retention (Legacy ZDR):

```text
CMEK keys can only be attached to workspaces in this organization that have inference data retention enabled.
```

The missing control is the **Encryption key** setting, which only a data-retaining workspace has. A single change resolves either symptom: select **Standard data retention** for the workspace concerned, and attach the key afterward.